**Q: Does Anthropic have anything official that helps Claude Code understand Swift code?**

Yes, the swift-lsp plugin. It provides the Swift language server, SourceKit-LSP, for Claude Code, which gives Claude Code code intelligence for Swift projects. The plugin lives in the `/plugins` folder of Anthropic's GitHub repository `anthropics/claude-plugins-official`, at `plugins/swift-lsp`. That folder holds the internal plugins that Anthropic develops and maintains. The repository also has a separate `/external_plugins` folder, which contains third-party plugins added before submissions moved to claude.ai/directory/manage, along with Anthropic's channel plugins. Since swift-lsp is under `/plugins`, it is one of Anthropic's own.